**A pairing session: where did the tool result go in a Claude Managed Agents trace?**

Two developers are looking at OpenTelemetry spans from a Managed Agents session on the Claude API.

**Noor:** I opened the turn span, the one that records a single agent turn, and there's timing and status but no text.

**Eli:** Check the destination's content mode. Metadata only is the default. A turn's content shows up only with Full content. Destinations also export only metadata, whatever the mode, for organizations that have a HIPAA or FERPA data-handling restriction with Anthropic.

**Noor:** Here's a session traced with Full content. I see `gen_ai.input.messages` and `gen_ai.output.messages`. Where's the system prompt?

**Eli:** In `gen_ai.system_instructions`, on the first turn span of the thread. You're on a later turn.

**Noor:** I assumed tool results count as input, but there's one in the output.

**Eli:** They can be on either side. The input attribute has your messages and your tool results, `system.message` events, and messages from other threads. The output attribute has the agent's messages, tool uses and tool results.

**Noor:** I only care about one `bash` call. Do I have to dig through the message lists?

**Eli:** No. Open its tool span. `gen_ai.tool.call.arguments` has the arguments, and `anthropic.tool_result.content` has the result, again with Full content.

**Noor:** This result looks cut off.

**Eli:** See whether `anthropic.content.truncated` is `true`. A span holds up to 0.75 MB of content by default, and tool spans drop blocks from the end of the result when they go over.